An IT team at a logistics company wants an inventory tool that shows everything attached to a given claude.ai project in its Claude Enterprise organization. The first draft makes one request and assumes it has the whole list.

The Compliance API's List project attachments endpoint returns one page at a time. The request is a `GET` to `/v1/compliance/apps/projects/{project_id}/attachments`, authenticated with a Compliance Access Key that has the `read:compliance_user_data` scope:

```bash
curl --fail-with-body -sS -G \
  "https://api.anthropic.com/v1/compliance/apps/projects/claude_proj_01KGp4eZNug9ri4kE35RSppq/attachments" \
  -H "x-api-key: $ANTHROPIC_COMPLIANCE_ACCESS_KEY" \
  -H "anthropic-version: 2026-10-21"
```

Each response includes `next_page`, an opaque token. The tool sends that token back as the `page` query parameter on the following request and repeats until `has_more` is `false`. A short or empty page is no signal to stop, because it can arrive while `has_more` is still `true`.